**Our organization blocks new API keys. I assumed that had nothing to do with MCP tunnels, since tunnel tokens aren't API keys. Right?**

It does affect them. In Claude Enterprise, both kinds of MCP tunnel token, connect tokens and setup tokens, follow the organization's setting for allowing new API keys. With new keys disallowed, an Owner in claude.ai sees **Creating tunnel tokens is turned off for this organization**.

Tokens that already exist keep working until they expire, so a tunnel can run normally while the setting blocks replacements. Ask your Anthropic account team how to allow new API keys, and ask before a connect token expires.